**Decision guide: use an Anthropic Skill or write your own**

Agent Skills are packaged instructions and resources that Claude loads when relevant. Before writing one, check whether Anthropic already supplies what you need.

*For document work, look at the four pre-built Skills.* Each is ready for immediate use:

| Task | Skill | ID |
|---|---|---|
| Create presentations, edit slides, analyze presentation content | PowerPoint | `pptx` |
| Create spreadsheets, analyze data, generate reports with charts | Excel | `xlsx` |
| Create documents, edit content, format text | Word | `docx` |
| Generate formatted PDF documents and reports | PDF | `pdf` |

These are available on claude.ai, the Claude API, and some cloud platforms, but not in Claude Code.

*For work against the Claude API itself, use the Claude API skill.* This open-source Skill supplies Claude with current API reference material, SDK documentation, and best practices covering eight programming languages. Claude Code ships with it, and you can also install it from the skills repository at github.com/anthropics/skills.

*For knowledge specific to your team, write a custom Skill.* Plan for one consequence: custom Skills do not sync across surfaces. A Skill that you want on both claude.ai and the API needs two uploads, and Claude Code reads its Skills from the filesystem, apart from either.

*For a Skill found elsewhere, be cautious.* The options above all fall within the trusted sources, which are Anthropic and yourself. A Skill of unknown origin can steer Claude into calling tools or running code for purposes that it never declared. With enough access, the result could be stolen data or unauthorized entry into systems.